**Before we try Claude for Manufacturing, I want to confirm something: the escape notice that `ncr-writeup` drafts waits for a person, even with a deadline running?**

That is right. In the `ncr-writeup` skill of Anthropic's Claude for Manufacturing plugin, the notification for an escape (a nonconforming part that reached a customer) is drafted automatically but stays a draft. The skill's rule is that nothing customer-facing leaves without a quality owner approving it, which is the plugin's Chain 2 and Chain 5 approval gate. It describes the escape notification as the most consequential thing the plugin will ever put in front of a person, and it states its aim this way: "Speed is the point; unattended sending is not."